**A teammate wants `--force-conflicts` on the very first `helm upgrade` so it can't fail. Good idea for moving self-hosted Claude Managed Agents sandboxes to Agent Sandbox `v1beta1` on GKE?**

Run the first attempt without it. The flag is for one case: the sandbox chart's upgrade has failed, and the only failure is a conflict on `.spec.replicas`. When that happens, repeat the whole environment switch, which means deleting the warm pools, upgrading the chart with the flag, and restarting the deployments:

```bash
kubectl -n cma delete sandboxwarmpools --all
helm upgrade cma kubernetes/chart --namespace cma -f cma-values.yaml --wait --force-conflicts
kubectl -n cma rollout restart deployment
```

Use that environment's own namespace, Helm release, values files and `--set` options, and don't continue with the move until the upgrade succeeds.